**Q: I've run a coordinator with a bunch of specialist subagents for a while. What's Anthropic's view on where those are headed, and would I have to convert them all at once?**

According to Anthropic's October 22, 2026 article "Building agents: When to fold subagents into your main agent loop," more of a system's subagents can become skills and tools as models get more capable and agents get longer running. Subagents are agents with their own context window, tools and instructions, orchestrated by a coordinator. Folding one in means turning its prompts into skills and its API calls into MCP tools for the main agent. You don't have to convert everything together, since the article says the move doesn't have to be made in one step.